One sentence to add and one kind of tag to leave out: both belong on the list when writing instructions for a grading model in a Claude API eval. Add a statement that extra length earns no credit in itself, because without it longer answers are reliably preferred. Omit anything identifying a response as "human", "baseline" or "reference". The addition counters verbosity bias, and the omission counters label deference.